`coworkTabEnabled` is a boolean in Claude Desktop's managed configuration that allows the Cowork tab. It was added in v1.9659.0 (2026-05-27). Administrators set this name as an MDM (mobile device management) key through a plist or the registry. The JSON version for local-file or bootstrap remote configuration uses a different name, `coworkSurface.enabled`, which is the `enabled` field of a top-level `coworkSurface` object.

```json
{
  "coworkSurface": {
    "enabled": "<boolean>"
  }
}
```